`/law-student:case-brief`, from the law-student plugin in anthropics/claude-for-legal, ties its confidence to what the student supplies. Given pasted case text, it extracts the holding, rule and reasoning confidently. Given only a case name, it works from knowledge, which the skill itself calls "Worth a lot less." In that situation Claude is told to mark every line it is unsure of with `[UNCERTAIN: specific reason]`, to strongly recommend confirming against the actual case before the brief enters an outline, and to say so when it doesn't know the case well enough.